**Q: Noticed `toolset_name` on both `tool_use` and `tool_result` blocks in the Claude API's beta Messages endpoint. Same meaning in both places?**

Nearly. In both blocks it names a toolset family, meaning the group that a toolset member tool is part of. On a `tool_use` block, `toolset_name` identifies the family that the called member belongs to. On a `tool_result` block, it gives the family of the `tool_use` that the result is paired with.

The field is optional in both places and may also be null. When you do supply a string, it has to be 1 to 64 characters long and match `^[a-zA-Z0-9_-]+$`, which allows letters, digits, underscores and hyphens. A value containing a space or a dot doesn't fit that pattern.